An open-source maintainer keeps being surprised when her repository's Claude Code configuration changes. She wants a note written when the project-level settings change, without noise from her personal ones.

A `ConfigChange` hook in Claude Code fits. Hooks are shell commands that run at lifecycle events, and the `matcher` field narrows them down. For `ConfigChange` it filters on configuration source: `user_settings`, `project_settings`, `local_settings`, `policy_settings` or `skills`.

```json
{
  "hooks": {
    "ConfigChange": [
      {
        "matcher": "project_settings",
        "hooks": [
          { "type": "command", "command": "date >> ~/project-config-changes.txt" }
        ]
      }
    ]
  }
}
```

Each event matches on its own field, so these values don't carry over. `InstructionsLoaded` filters on load reason (`session_start`, `nested_traversal`, `path_glob_match`, `include`, `compact`), and `DirectoryAdded` filters on how the directory was added (`slash_command`, `register_repo_root`).